**A `web_search` list does not bind `web_fetch`**

The domain list on a `web_search` entry in a Claude Managed Agents toolset (beta header `managed-agents-2026-04-01`) governs `web_search` alone. `web_fetch` reads the list on its own entry. Setting `allowed_domains`, the only hosts a tool may reach, for search therefore says nothing about which pages can be fetched. The two entries do not have to use the same kind of list either: search can carry `allowed_domains` while fetch carries `blocked_domains`, the hosts a tool may never reach.